"The AI Investment Firm", Anthropic's guide, describes a quantitative research loop run with three kinds of agents. A planner agent proposes hypotheses. Researcher agents write and test signal code in isolated copies of the codebase. An evaluator agent scores each signal against the firm's criteria. The human researchers then review the scored signals and decide which ones to pursue.